**Question:** We run the same Claude agent behind a voice line and a chat window. One latency number should cover both, right?

**Answer:** Probably not. In the Claude Cookbook's latency optimization example, the fictional insurer Acme runs one agent in two products and measures each differently. The voice phone line uses p90 time to first token (TTFT, how long until any response appears, at the 90th percentile), because a caller can't tolerate long silences at all. The chat agent uses p50 time to last token (TTLT, how long until the whole response arrives, at the median), because it will accept longer sessions on hard cases.

Both share one accuracy bar: at least 95% of tasks correct, or one wrong answer in twenty. These are Acme's targets, so set yours from your own users' needs.